**Rate limits for a single workspace**

*I found `client.beta.organization.rate_limits.list` in the Python SDK and figured that's also where I'd look up one workspace's limits. Is it?*

That call reports the organization's rate limits. A workspace's limits have their own endpoint in Claude's Admin API, nested under the workspace: `GET /v1/organizations/workspaces/{id}/rate_limits`. The Python accessor follows the same nesting and takes the workspace ID as its argument:

```python
workspace_id = "<workspace-id>"
for limit in client.beta.organization.workspaces.rate_limits.list(workspace_id):
    print(limit)
```

With the `ant` CLI, the command is `ant beta:organization:workspaces:rate-limits list`. Both rate-limit lists, organization and workspace, support pagination. The Python iterator above moves through the pages automatically, while a raw curl request returns one page at a time.